Listing chats and reading their messages are separate steps in Anthropic's Compliance API. Message history for one chat has its own endpoint:

```http
GET /v1/compliance/apps/chats/{claude_chat_id}/messages
```

For listing, the API defines an object that carries metadata about a chat and leaves the messages out. A developer who looks for message text in that object will not find any. Its name is `ChatListResponse`.